**Controlling length, structure and content in Claude's output**

Suppose a story written by Claude must stay under 1,000 words, contain a clear action that reveals the character's talent, and have at least one supporting character. The first requirement is a length constraint, the second a structural requirement and the third a content specification. Listing attributes like these in the prompt is the technique called quality guidelines, one of two main ways to be specific with Claude.